A non-interactive Claude Code session can be made to tell its host that it is idle each time a turn ends, regardless of background work that has not finished. By default, a live background agent or workflow run would keep the session reporting a running status. The environment variable that changes this is `CLAUDE_CODE_BG_TASKS_REPORT_RUNNING`, given the value `0` on Claude Code v2.1.269 or later:

```json
{
  "env": {
    "CLAUDE_CODE_BG_TASKS_REPORT_RUNNING": "0"
  }
}
```